**Code review flagged my "cleanup" function that tidies old messages before each Claude Mythos 5.2 call. Overcautious?**

The reviewer is right. To keep Claude Mythos 5.2's reasoning across turns, pass every `thinking` block back unchanged on every turn, including empty ones, and keep the history append-only: add new turns without rewriting earlier ones. Changing `system`, `tools` or earlier messages and then returning thinking blocks fails the prefix check, which gives a 400 error. Append-only history also keeps the prompt cache warm.

Since your code builds `messages` itself, test it against `claude-mythos-5-2`. Run a session with the `thinking-binding-controls-2026-08-01` beta header and `prefix_mismatch_behavior: "drop_block"`, log `input_transformations`, and fix every `prefix_binding_mismatch` entry.